**Users paste a server URL into my MCP client, and I can't tell which transport is behind it. What do I try first?**

Start with a POST. A Model Context Protocol (MCP) client that wants to support older servers on the deprecated HTTP+SSE transport (protocol version 2024-11-05) should accept the URL from the user knowing that it may point to either the old transport or Streamable HTTP. It then attempts to POST a request to that URL with an `Accept` header listing both content types:

```text
Accept: application/json, text/event-stream
```

If the POST succeeds, the client can assume that the server supports Streamable HTTP. A failure may indicate the old transport, depending on the status code and the response body.